Once your courses from anthropic.skilljar.com have been brought across, you will find them on the Your learning page of Claude Academy. You also won't see the prompt to import again: after a completed import, the banner labeled "Import your Skilljar progress" stays gone. Its absence at that point is expected behavior and not a sign of a problem.